A master's student on a subscription plan opens her laptop to find that her long proof attempt halted after most of one round's helpers produced nothing. She fears she must begin again from round one.

Her run of `/math-proof:siege`, from the math-proof plugin for Claude Code, stopped under the FLOOR rule. That rule applies when a round's answered and partial queries together, after the one re-run, number fewer than the FLOOR value that the bookkeeping script printed. The skill has Claude tell the user three things at that point. The likeliest cause is a usage limit or an outage that cut the workers off. The run's files are intact. Giving the same `/math-proof:siege` line again in the same directory resumes the run once the cause has cleared. She should therefore wait for that, then repeat her original command there.